A parser at a translation agency splits each session's product label on the slash and takes the second half as the app name. It crashed on a record whose label had no slash, and the quick patch defaults such records to Word.

That default is a guess. In Compliance API session responses for Claude Enterprise organizations, `product_surface` identifies the product, and a value such as `office_agents/word` names the app. The bare value `office_agents` does not say which app the session came from. It can come from Claude for Microsoft 365 or from the Claude add-ins for Google Docs, Google Sheets, and Google Slides, so even the vendor is undetermined.

A better patch files these records under a category such as "office add-in, app unknown."